The system prompt of an agent in Claude Managed Agents has a specific job once dynamic workflows are turned on: the developer uses it to tell the agent when to start a workflow run. A workflow run is the server's background execution of a program that the agent writes to send out many agents. Dynamic workflows were released in beta on October 9, 2026.